**Storing an agent's prompt and config together**

A Managed Agents agent's system prompt can sit in the same file as its settings. Write the prompt as Markdown text and put the configuration above it in YAML frontmatter. This example uses `claude-sonnet-5-6` and the `agent_toolset_20260401` toolset with an `auto` permission policy and both web tools switched off:

```markdown
---
name: Summarizer
model: claude-sonnet-5-6
tools:
  - type: agent_toolset_20260401
    default_config: {permission_policy: {type: auto}}
    configs:
      - {name: web_fetch, enabled: false}
      - {name: web_search, enabled: false}
---

You are a helpful assistant that writes concise summaries.
```

Saved as `agents/summarizer.md`, it is the agent format read by `ant apply` in Anthropic's `ant` CLI, 2.18.0 or later.